# `Managed settings contain invalid entries, including PreToolUse/PermissionRequest hooks that are NOT loaded; fix or remove each entry:`

Claude Code shows this configuration warning when the managed settings, which come from your organization, hold entries that aren't valid. Among those entries are `PreToolUse` or `PermissionRequest` hooks, and the warning stresses that these hooks are not loaded. Go through the entries it lists and either repair or remove every one of them.